Editing a Claude API telemetry destination (an OTLP/HTTP endpoint that receives OpenTelemetry spans) from a shell takes a JSON body, a JSON content type and the API key as a bearer token. This command renames one:

```bash
curl https://api.anthropic.com/v1/organizations/telemetry_destinations/$DESTINATION_ID \
    -H 'Content-Type: application/json' \
    -H 'anthropic-version: 2026-10-21' \
    -H "Authorization: Bearer $ANTHROPIC_API_KEY" \
    -d '{"display_name": "Production collector"}'
```

Neither `anthropic-version` nor `anthropic-beta` is a required header here. The operation being called is the beta Update a Telemetry Destination endpoint.